A freelance comic artist has been told to have a lawyer look over her removal request before she sends it. She has never hired one and doesn't know where to start looking.

For non-lawyers who need counsel, the takedown skill in the ip-legal plugin of `anthropics/claude-for-legal` lists places to find a licensed attorney, solicitor, barrister or other authorised legal professional. The list appears with the gate that precedes a DMCA takedown notice:

- The professional regulator's referral service: the state bar in the US; the SRA/Bar Standards Board in England & Wales; the Law Society in Scotland, Northern Ireland, Ireland, Canada or Australia; or the jurisdiction's equivalent.
- The ABA IP section referral roster, in the US.
- Law school IP clinics, for individual creators and small businesses.

As an individual creator, she fits the group the skill names for the clinics.